`inferenceStreamIdleTimeoutSec`, the gateway-only stream idle timeout of Claude Desktop on third-party (3P), also decides when a fully silent stream fails. If the LLM gateway sends no keep-alive pings (SSE `ping` events or `:` comment lines) on a streaming response, each attempt fails a minute or so after that many seconds of silence. The default is 300 seconds. A separate bound covers an attempt that receives no response headers: it fails after 15 minutes at most.